**Learning goals of AI Fluency for Scientists**

AI Fluency for Scientists, a beta course on Claude Academy, sets three abilities as its learning goals. The first is getting help with the analysis of sensitive data without sharing the data itself. The second is asking for answers that can be checked, with the code, assumptions and sources shown. The third is handing off a whole workflow and then testing whether the result can be trusted.